**Where does "will this work with that?" go? I'm borrowing Anthropic's example intent categories for a Claude ticket router and expected a single home for compatibility.**

There are three, each under a different top-level intent:

- **Technical issue** includes "compatibility issue," next to hardware problems, software bugs and performance problems.
- **Product information** includes "product compatibility questions," next to feature, pricing and availability topics.
- **Integration and API** includes "third-party compatibility inquiries," next to integration assistance and API usage questions.

The topic of compatibility alone doesn't settle the category. Spell out in your own definitions what separates the three, since accurate classification with Claude depends on a well-defined list of intents.